Marisol runs a two-person landscaping business and already keeps a notebook full of passwords for her invoicing tool, her supplier portals and her scheduling app. She wanted to add a plugin to Claude, but she dreaded inventing yet another username and password for it.

A feature that Anthropic announced in the Claude changelog on December 16, 2026 addresses this. In beta, users can sign up for or sign in to supported plugins with their Claude account. The point, in the changelog's words, is to have "one less login to manage." If the plugin that Marisol wants is a supported one, she uses her Claude account to sign up for it and can add it without creating a separate login. The feature covers supported plugins, so she should check whether hers is among them.